**Claude Code 2.1.339 (December 7, 2026), by audience**

| If you use | The release added |
|---|---|
| Bedrock, Vertex or Foundry | Haiku 5.5 as a choice in `/model` |
| Code Mode | Remote Control, `/background` and `/fork` |
| Mods | Messages, tools and a `from` option in `$.model.complete` and `$.model.stream` |
| Auto mode | Two warnings about the end of its built-in safety check |
| The VS Code extension's new look | Suggested tasks, Find, session renaming and MCP forms |

Three rows need more detail.

For Mods, the `from` option on the two model calls continues a conversation from its cached prefix.

The first auto mode warning announced that the built-in safety check is ending. It was added for sessions that reach Anthropic directly or through a gateway and don't get the server-side check that replaces the built-in one. The second warning covered hooks that edit tool input and what will change for them after the built-in check ends, again for sessions that connect directly or through a gateway.

All four VS Code items in the table belong to the new look. With suggested tasks, Claude can propose a follow-up, and one click starts it in a new session. Find searches the chat with Ctrl+F, or Cmd+F on macOS. Claude can rename its session on request or when the topic has clearly changed. Forms let you answer an MCP server that asks for your input.